Judging what an advisor model adds requires a score for the executor model with no advisor. In Anthropic's August 2026 tests of a Claude Opus 5 advisor on its SWE-bench Pro coding subset, there were two pairings to judge: one at default effort (a run on August 7 and an exact replication on August 8) and one at low effort (a single run on August 8). Both are measured against the same reference, 77.4%, which Claude Sonnet 5 earned by itself in two runs at its default effort.